**Two workspace values in one AWS rate limits request**

A workspace identifier appears in two places in the example curl call that lists a workspace's rate limits on Claude Platform on AWS. The first is the URL, where `$WORKSPACE_ID` fills the path parameter of the Claude API's beta List Workspace Rate Limits endpoint. The second is a request header filled from a separate variable, `$ANTHROPIC_AWS_WORKSPACE_ID`:

```
URL path: /v1/organizations/workspaces/$WORKSPACE_ID/rate_limits
Header:   anthropic-workspace-id: $ANTHROPIC_AWS_WORKSPACE_ID
```

That header is named `anthropic-workspace-id`, and it accompanies the path parameter without replacing it.